External Storage is the Admin API's term for the record that Anthropic keeps of your bucket. The term does not refer to the bucket itself, which is a resource you create in your own cloud account. You encounter it when you use the Admin API to set up customer-owned storage on Amazon S3, the Enterprise Frontier Safeguards (EFS, beta) feature that keeps a workspace's Sealed Safety Data in that bucket.